An unverified email reaches the support inbox of a design-asset library: "Here is our URL, please let our agents in." The library's MCP server accepts workload authorization grants from Claude Managed Agents, the short-lived JWTs that identify an agent and its organization (beta, available by request). Pasting the URL straight into the database would skip the required checks.

The URL is supposed to be a customer issuer, the Anthropic URL identifying the organization that runs the agents. Trusting one is done once per customer:

1. Obtain the URL over a channel where the library can confirm who the customer is.
2. Confirm that it begins with `https://identity.anthropic.com/issuers/`.
3. Save the full URL with that customer's account, or accounts if there are several.

Each later grant's `iss` claim must exactly match a stored URL.